**Our team has a long runbook and a code review checklist. Should I paste them into Claude Tag's memory so it always follows them?**

Keep them out of memory and point Claude to them instead. Saved instructions in Claude Tag should be short, because long entries crowd out everything else. Channel memory works best holding stable facts, not a running log of events.

Longer playbooks belong in a repository Claude can read. You can link the runbook, style guide, or review checklist in the Slack channel, or store it where Claude can read it, instead of re-describing its contents in memory. The documents that onboard a person to your team work as context the same way. Save memory for brief rules such as "reports go out as tables."